Ticket routing with Claude means using Claude to classify customer support tickets by intent, urgency and other criteria. Intent here is what the customer is asking about, such as a technical issue or an order. The workflow has two stages: first write and deploy a classification prompt, then evaluate how well the routing performs and improve it.